**What number should trigger a summary?**

An application's real input budget is the guide for deciding when its Claude API conversation gets summarized: put the trigger near that budget. A demonstration has the opposite need, because a brief conversation would never grow that large, so Anthropic's Python example picks a deliberately small value. In that example of keep-tail compaction (beta header `compact-2026-09-04`), where older turns are summarized and recent ones kept verbatim, the trigger is this constant:

```python
COMPACT_AT_TOKENS = 2000
```